`str_replace` is the command in the Claude API's text editor tool (`str_replace_based_edit_tool`) that replaces a piece of text in a file, and it requires an exact match for that text. Claude supplies the old text as `old_str` and the new text as `new_str`. Your application, which performs the edit, should make sure the old text occurs exactly once, and should return an appropriate error message if it occurs zero times or more than once.